**Anthropic.GoogleCloud 0.3.0 and the v1 endpoints**

Anthropic.GoogleCloud 0.3.0, released on 2026-10-20, changed which endpoints the Google Cloud integration of the Anthropic C# SDK uses: with that release, the package used the v1 endpoints. The release notes recorded the switch as a feature in the `google-cloud` area, in the same entry that added the organization endpoint. Version 0.3.0 came after 0.2.0 (2026-10-14) and before 1.0.0 (2026-10-21).